**Built-in `gh api` is off on a self-hosted runner**

Where settings guard Claude's GitHub tools by name, a Claude Code self-hosted runner leaves its built-in `gh api` off by default. That default was introduced on November 19, 2026, in version 2.1.328. An operator who wants the built-in `gh api` available in such a setup enables it with this option:

```
--use-anthropic-gh true
```